**A binder design session in sequence, as the Binder Gauntlet template declares it**

The Binder Gauntlet guide (GitHub repository anthropics/life-sciences) supplies a template use case statement that an organisation adapts and declares to the program granting its model access. The statement lays out what the program's model does in each session and what people do afterwards.

1. **Inputs.** Work starts from public Protein Data Bank entries and UniProt records. The organisation's own unpublished structures of the same kinds of target come later.
2. **Site selection.** The model reads experimental structures of a target protein domain and proposes a binding site, stating its rationale.
3. **Design.** It runs backbone-generation and sequence-design tools, which produce candidate miniprotein binders of roughly 50 to 120 residues.
4. **Refolding and filtering.** Each candidate is refolded with structure-prediction programs. Candidates are then filtered and clustered on the programs' interface confidence and on agreement with the design model.
5. **Controls and profiling.** Public control sequences go through the same screen, and each design's sequence liabilities and surface properties are profiled against public reference proteins.
6. **Write-up.** Three documents result: a panel of designs with per-design scores, a validation and developability dossier, and a report of what was done and what was not checked.
7. **Human review.** A protein scientist reviews every panel before any sequence is ordered, expressed or tested. This review includes sequence searches against known proteins and a check with a structure predictor that was not used in the session.
8. **Assays.** Binding is established only by assays in the organisation's own laboratory or a contract laboratory.

The statement classes everything produced in steps 2 to 6 as computational predictions only, and says that the model's scores never establish binding.